At the end of a sprint, Leila clears old Claude Code tasks from her list. One row refuses to go: she tries to remove it, the attempt to stop it fails, and it stays. Another row vanishes and then comes back a moment later.

Both symptoms match older behavior of agent view, the research-preview screen for background sessions that `claude agents` opens. Pressing `Ctrl+X` twice there deletes a session. Before Claude Code v2.1.216, a failed stop cancelled the pending delete. That release made the double press delete the session even when the stop attempt fails. It also fixed the returning row: a deleted session whose worker process had died no longer reappeared on the next refresh. Leila can move to v2.1.216 or later, open agent view, and press `Ctrl+X` twice on each leftover session.